**The five checkpoints on a tunneled connector's path**

In Claude Enterprise, a connector in claude.ai can reach an MCP server through an MCP tunnel. The tunnel stack, installed with Helm or Docker Compose, includes a tunnel client and a proxy. If a connector can't be added, or it is added but offers no tools, its request stopped at some point along this path, and the checkpoints are examined in a fixed order.

The tunnel client's connection comes first. The **Ready** label on the tunnel's page in claude.ai says nothing about it, so it needs its own check. For a client that never connects, the built-in `doctor` command runs the diagnosis, and each install type keeps the config file in a different place:

```bash
# Helm: choose a pod that isn't Ready
kubectl -n mcp-tunnel exec <pod> -c tunnel-client -- \
  /tunnel-client doctor --config /etc/tunnel-client/config/tunnel-client-config.yaml

# Docker Compose: run in the deployment directory
docker compose exec tunnel-client /tunnel-client doctor --config /etc/tunnel-client/config.yaml
```

The second and third checkpoints concern the tunnel itself. It must appear under **Tunnels** in the organization that the connector belongs to, and it must hold a certificate. As long as its page reads **Needs certificate**, Claude doesn't send it any requests.

The last two concern the connector URL. Its subdomain has to correspond to a route in each install, and Docker Compose additionally requires the name under `servers` in `config/tunnel-client.yaml`. A name that isn't known never gets as far as the proxy, so the remedy is to fix the URL or add the route. Finally, the URL must carry the MCP server's path, such as `/mcp`.

For a research preview tunnel, this sequence applies only on release 3.0.0 or later.